"Do we need new credentials for every extra machine?" asks the infrastructure lead at a car-sharing service. Claude reaches their fleet-location server through a single VM, and she wants two more so that one host is not the only path.

With MCP tunnels for Claude Platform (research preview), the Docker Compose configuration can be replicated across several hosts for availability, and nothing new has to be issued: one tunnel token and one set of certificates serve every replica. On each additional VM:

1. Copy over the `mcp-tunnel/` deployment directory.
2. Set `TUNNEL_TOKEN` in the host environment. Installations with programmatic access use `$(sudo cat data/tunnel-token)`; manual ones use the value copied from the Claude Console.
3. Start the containers.

```bash
cd mcp-tunnel
export TUNNEL_TOKEN=$(sudo cat data/tunnel-token)   # programmatic access
docker compose up -d
```

The compose file has no default for the variable, so step 2 applies to every host.